A school district's Google administrator, Dana, has been told to add Claude as something staff can sign in to with their district accounts. She is looking at the Google Admin console and isn't sure where the connection begins.

Google Workspace single sign-on for Claude (Team plans, Enterprise plans, and Console organizations with a parent organization) begins with a custom SAML app, the entry in Google that handles sign-in to Claude. With Super Admin access, Dana does the following:

1. In the Google Admin console, she goes to Apps → Web and mobile apps → Add app → Add custom SAML app.
2. She names the app "Claude" and clicks "Next."
3. She downloads the IdP (identity provider) metadata XML and clicks "Next."

She keeps that XML file, because the WorkOS setup flow in her Claude organization's settings will prompt her to upload it.